The ChEMBL Connector is a listing in the Claude marketplace, where it appears under the short name "ChEMBL" with the tagline "Access the ChEMBL Database". Its function is to give Claude access to that database, a manually curated resource of bioactive drug-like compounds. The marketplace page for the connector carries an "Add to Claude" link and names six tools.